Every merge to the main branch of a greenhouse-monitoring app triggers a job that updates the app's agent definitions through Terraform. The job authenticates with an API key that someone pasted into the pipeline's secrets, and the team wants to know what it should use instead.

For the Anthropic Terraform provider (`anthropics/anthropic`, in beta) running against the Claude API in a pipeline, the recommended credential is a Workload Identity Federation profile. The job selects it by name through the `ANTHROPIC_PROFILE` environment variable:

```bash
export ANTHROPIC_PROFILE=greenhouse-ci
terraform apply
```

An API key is only a fallback. The old key must also stop being exported, since `ANTHROPIC_API_KEY` silently beats every profile unless the provider block sets `profile`. For Claude Managed Agents resources, the federation profile needs the `workspace:developer` scope. The federation environment variables, such as `ANTHROPIC_FEDERATION_RULE_ID`, shouldn't be used in the profile's place.